Medicare Part B coverage policies can be reached from Claude through a connector to the CMS Coverage Database. Among the material it opens up are two kinds of determinations: national ones (National Coverage Determinations, or NCDs) and local ones (Local Coverage Determinations, or LCDs). Someone looking for this in the Claude marketplace will find it titled "CMS Coverage"; its listing calls it the CMS Coverage Connector.